The error code `organization_requires_own_api_key` accompanies this 403 `permission_error` from a Claude Compliance API project delete in the new projects experience:

```text
The project's organization has compliance settings under which only an API key created in that organization can delete this kind of project. Nothing was deleted.
```

A delete of one of the project's files can carry the same code in `error.details.error_code` with other wording. Send the request again using a Compliance Access Key that covers only the project's organization.